# Session renewal in the Claude apps gateway

A developer who signs in to a Claude apps gateway from Claude Code completes a browser login at the organization's identity provider (IdP) and receives a session with a limited lifetime, controlled by `session.ttl_hours` in `gateway.yaml`. What happens at expiry depends on whether the gateway holds a refresh token from the IdP.

With a refresh token, the gateway extends the session silently and the developer sees no prompt. The same mechanism cuts off access: when the IdP has disabled an account and denies the following refresh, the session stops within `ttl_hours`. To obtain the token, the gateway includes the `offline_access` scope in its request by default. Some IdPs demand explicit consent before granting offline access, and for those the OAuth client must be set up to permit it.

Google Workspace is an exception to the default, because Google disregards `offline_access`. A gateway using Google gets refresh tokens from these two settings, given as key paths:

```text
oidc.scopes: [openid, profile, email]
oidc.extra_auth_params: { access_type: offline, prompt: consent }
```

Without refresh tokens, there is no silent path. If the IdP can't issue them at all, developers go through the browser login again each time a session expires. An administrator can stop this from recurring every hour by setting `session.ttl_hours` to `8` or `12`. That change carries a security trade-off: someone disabled at the IdP can go on using the gateway until the extended lifetime has passed, which is up to eight hours at a value of `8` and up to twelve at `12`.